**Q: What does `/security-review` do, and is it only an internal Anthropic tool?**

The `/security-review` command is generally available. Anthropic Deputy CISO Jason Clinton described it on July 21, 2026 as the productized version of his security team's internal review workflow. It looks for places where potential attacker-controllable input enters, scans for suspicious links, and then verifies its findings. Clinton's team started out with a CLAUDE.md file that instructs the agent to run `/security-review` as a final step before opening a pull request (PR). By the date of his article, Anthropic's code-stage reviews took place while Claude generated the code.